**Comparison guide: provider idioms behind an MCP sampling client**

A Model Context Protocol client that answers `sampling/createMessage` requests with tools has to translate between MCP's types and a model provider's API. SEP-1577 (created 2025-09-30, Final, a historical record superseded in authority by the current specification) recorded the differences below as they stood at the time.

| Topic | Claude API | OpenAI API | Gemini API |
|---|---|---|---|
| Tool calls | `tool_use` part in an assistant message | `tool_calls` nested in an assistant message | tool use parts |
| Tool results | `tool_result` part in a user message | `"tool"` role message with `tool_call_id` | `function` role |
| Disabling parallel calls | `tool_choice.disable_parallel_tool_use: true` | top-level `parallel_tool_calls: false` | not possible |

**With the Claude API**, roles need little translation, since it has only `"user"` and `"assistant"`, as sampling does. Stop reasons are spelled differently. Anthropic's `stop_reason` takes `"end_turn"`, `"max_tokens"`, `"stop_sequence"`, `"tool_use"`, `"pause_turn"` or `"refusal"`, while sampling's `stopReason` names `"endTurn"`, `"stopSequence"`, `"toolUse"` and the singular `"maxToken"`, and accepts any other string.

**With OpenAI**, four roles exist: `"system"`, `"user"`, `"assistant"` and `"tool"`. Results that sampling carries in user messages belong under the `"tool"` role there.

**With Gemini**, position replaces identity. Tool calls have no ids, and results must follow the exact order of the calls. A client could create its own ids and sort results by them.

On parallel calls, the proposal favoured Anthropic's flag over OpenAI's parameter, because leaving it unset means false and parallel calls stay allowed. The flag was later removed from sampling's `ToolChoice`, so a request under the accepted design has no such field to translate.